An office coordinator at a fabrication shop asks for a finished quote to be saved as a file, with no long text in the chat. She also assumes the approver's name will come from her login.

Claude for Manufacturing's quote-build skill handles both differently. It tells Claude to print every document it produces in the reply, in full. Saving an extra copy as Word or Excel is fine, never as `.txt`, but a file instead of the reply is not. The person reads the reply, and every delimited block and outbound check lives there, so a document only on disk has been neither seen nor checked.

The name on an approval is asked for, never taken from the account. A record handed to another skill is saved and summarised, never pasted as raw YAML. These rules follow `shared/replies.md`.